**Zoom REST API success statuses: 200, 201 and 204**

`200 OK`, `201 Created` and `204 No Content` are the three success statuses listed for the Zoom REST API in `common-errors.md`, a reference in the partner-built Zoom plugin of Anthropic's knowledge-work-plugins repository. With `200 OK` the request succeeded and the client parses the response body. With `201 Created` a resource was created, and the client checks the `Location` header for the new resource URL. With `204 No Content` the request succeeded without a body, which the reference calls common for UPDATE and DELETE operations.